In Farah's support-desk app, a staff member can switch on a ticketing integration in the middle of a conversation with the agent. Her code attaches the new tool server, then sleeps five seconds in the hope that it is ready before the next message goes out.

The sleep is unnecessary. In the TypeScript Agent SDK, the promise from `setMcpServers()` resolves only after newly added stdio, HTTP and SSE MCP (Model Context Protocol) servers have connected or failed. Farah can await it and send the next message, because tools from the servers that connected are available on the next turn. The resolved value is a `McpSetServersResult`, with two lists of servers and a record of error text that she should check before telling staff the integration is live.

```typescript
type McpSetServersResult = {
  added: string[];
  removed: string[];
  errors: Record<string, string>;
};
```